A team building a dashboard for agricultural buyers wants Claude to look up recent crop statistics online and then chart the trends. They know what the product should do, but they need the exact declarations to put in the request.

The Claude API covers this with two Anthropic-provided tools, web search and code execution, which together form the research agent pattern. The `tools` array looks like this:

```json
{
  "tools": [
    { "type": "web_search_20260209", "name": "web_search" },
    { "type": "code_execution_20260521", "name": "code_execution" }
  ]
}
```

The snippet shows only the `tools` part of the request. Each entry has a `type` and a `name`: `web_search_20260209` goes with `web_search`, and `code_execution_20260521` goes with `code_execution`. The first lets Claude find the crop data, and the second lets it run Python to process or visualize what it found.